A consultant who trains nonprofit staff wants an easy way to show how a fundraising plugin's tools for gifts, repeat giving and donors are organized. In Fundraise Up for Organizations, listed in the Claude marketplace, these tools follow one naming pattern. Donations, recurring plans and supporters each have three tools: a singular name, a plural name, and a plural name ending in `_stats`.

```
get_donation
get_donations
get_donations_stats

get_recurring_plan
get_recurring_plans
get_recurring_plans_stats

get_supporter
get_supporters
get_supporters_stats
```

Two further tools stand outside the sets of three, `get_campaign` and `get_company_info`. On a training slide, the consultant can lay out the nine tools as a three-by-three grid with donations, recurring plans and supporters as the rows, then add those two beneath it.